Yuki works in Japanese and has been running Claude Code's findings and advice through a translator. She has also had to guess where to paste the lines it suggests for her CLAUDE.md.

The `/insights` command addresses both since Claude Code 2.1.359, released January 5, 2027. It began writing its findings and advice in the language set in `/config`, so Yuki sets her language there and then runs `/insights`. It also began showing where each suggested CLAUDE.md addition should go, which removes the guessing about placement.

In the same release, `/insights` became a built-in plugin. A colleague of hers who has no use for it can open `/plugin` and turn it off there.